# Troubleshooting: a request fails after a mid-loop edit in the tool runner

**Applies to:** the tool runner (beta) in the Claude API SDKs, the helper that loops through Claude's tool calls for you.

**Symptom:** your code changed the system prompt, the tool list, or an earlier message while the loop was running, and the edit failed or the next request returned a 400 error.

**Cause 1: the runner is on a message thread.** Where threads are available, the runner uses one by default. A thread doesn't allow edits to the system prompt, the tools, or the fixed parameters. Creating the runner without a thread removes this restriction.

**Cause 2: preserved thinking.** On models with preserved thinking, a change to the system prompt, the tools, or an earlier message makes the thinking blocks that follow it invalid. A 400 error on the next request can result. Don't rule this out because your request never asked for thinking, since the error can occur anyway.

**Fix:** leave what was already sent unchanged. On models that support mid-conversation system messages and tool changes, two routes cover common needs:

1. For new instructions, take over the message history (manage it in your own code for that turn) and append a system message after the turn's tool results.
2. For a different tool set, call `add_tools()` or `remove_tools()` in Python or Ruby. The names are `addTools()` and `removeTools()` in TypeScript and PHP, `addTool()` and `removeTool()` in Java, and `AddTools()` and `RemoveTools()` in C# and Go. The runner must be created with the `inline-tools-2026-09-15` beta, on a platform that accepts it.